Claude Certified Developer: Foundations is the credential in Anthropic's Claude Certification Program for engineers who build applications with Claude. It includes training on three subjects: the Claude API, tool use and agent development. The certification was one of three new role-based credentials that Anthropic announced on July 23, 2026, when the program grew to four.